A logistics analyst has started using an AI model at work and finds that it can discuss shipping delays in general terms but cannot see the company's order system or change anything in it. She wonders whether there is an agreed way for models to talk to outside software at all.

There is. The Model Context Protocol (MCP) is an open standard that defines how large language models (LLMs) communicate with external systems. It gives an LLM a foundation for connecting with external systems, tools and applications, both to access data and to take actions. In practice, the AI application implements an MCP Client, and the external system makes its tools and data available through an MCP Server. Because MCP is open-source, anyone can build either side.